**How do I track subagents starting and stopping in Claude Managed Agents?**

Read the session stream. In a Managed Agents (beta) multiagent session, each agent runs in its own thread, a context-isolated event stream, and the session stream reports thread lifecycle through five event types:

- `session.thread_created`
- `session.thread_status_running`
- `session.thread_status_idle`
- `session.thread_status_rescheduled`
- `session.thread_status_terminated`

All five carry `session_thread_id` and `agent_name`. The id tells you which thread the event concerns, and the name tells you which agent runs in it. For a status dashboard, key a table on `session_thread_id`, label each row with `agent_name`, and update the row as events arrive. You don't need to open each subagent's own stream for this, because these transitions appear on the session stream.